# Design note: outbound traffic for air-gapped Claude Desktop on 3P

**Goal.** Run sessions in Claude Desktop on third-party (3P) with the inference provider as the only egress, meaning the only destination outside the network.

**Components.** Standard installs depend on `downloads.claude.ai` for the VM workspace bundle and the Claude CLI binary. We choose the offline installer, which embeds both and verifies them against checksums compiled into the application, so starting a session requires no connection to Anthropic. Our distribution tooling must handle packages that are much larger than the standard ones.

**Updates.** `disableAutoUpdates` is `true`. On Claude Desktop 19.28495.1 or later, this also means that the app doesn't turn to `downloads.claude.ai` for a component included in the offline installer.

**Model catalog.** Left alone, the app keeps requesting the catalog from `downloads.claude.ai`. The two options are `modelCatalogEnabled` set to `false`, or `modelCatalogUrl` pointed at a mirror inside the network.

**Result.** With updates off and the catalog off or mirrored, sessions need egress to the inference provider only. Under those settings, the diagnostic report in 19.28495.1 or later leaves `downloads.claude.ai` untested.

**Open decision: Web Fetch.** In Code sessions, Web Fetch checks every domain against Anthropic's blocklist, and it fails if `api.anthropic.com` can't be reached. On a network that blocks that host, the tool fails unless `skipWebFetchPreflight` is `true`. That setting lets pages be fetched without the blocklist check, so the team should decide on it deliberately.